Running Python code that extracts text from a legal PDF, summarizes it with Claude and scores the summary takes eight packages: `anthropic`, `pypdf`, `pandas`, `matplotlib`, `numpy`, `rouge-score`, `nltk` and `seaborn`. A Claude API key is needed as well. These are the prerequisites of "Summarization with Claude", the Claude Cookbook guide published August 7, 2024, whose install line reads:

```
%pip install anthropic pypdf pandas matplotlib numpy rouge-score nltk seaborn --quiet
```